**What starter templates did ABC Legal give its agent builders?**

Two. Brandon Fuller, CTO of the legal document delivery company ABC Legal, spent a week building a starter kit for Claude Managed Agents, with the templates stored in dedicated git repositories. The first template is for event-driven agents, which start the moment something happens, for instance when a new job arrives or a document comes back from a court. The second is for scheduled agents, which run on a timer set to hourly, daily or weekly.